**Q: I'm new to the Claude for Manufacturing plugin. If I open a fresh chat next week with no project, how would it know which suppliers I already asked for quotes?**

Step 10 of the supplier-quote-request skill, tracking responses, keeps its state between runs in the `## Sourcing events` block on your Open work page. A new chat with no project finds the event's whole history there: who was asked, when you said it was sent, who responded, who was chased, and the decision. The block is written without an approval gate. It skips the two-turn approval used by the plugin's `onboarding` skill because it is the buyer's own working record, not plant configuration.